Claude's new memory experience, the improved version of memory from chats that replaces the legacy one, has two availability limits for Team and Enterprise organizations. It isn't available to organizations with HIPAA or public-sector agreements. Organizations with a custom data retention period that covers chats get it only when the new unified Claude experience is on.